Triggers decide when a Claude Code cloud scheduled task (research preview, formerly a routine) runs. There are three types:

* **Schedule** runs the task on a recurring cadence such as hourly, nightly, or weekly, or once at a specific future time.
* **API** starts the task on demand when an HTTP POST with a bearer token is sent to the task's own endpoint.
* **GitHub** runs the task automatically in response to repository events such as pull requests or releases.